Version 2.0 of the Contributor Covenant and Mozilla's code of conduct enforcement ladder are the two outside works credited for the community rules of Claude Code Action. The Covenant is the document from which the rules were adapted, while Mozilla's ladder inspired the Community Impact Guidelines used to set consequences for violations. Both credits appear in CODE_OF_CONDUCT.md in Anthropic's GitHub repository anthropics/claude-code-action.